**Delegating heavy reading without filling the coordinator's context**

When a workflow calls for reading many documents but the lead agent needs only the conclusion, the reading can go to another agent. The documents then occupy that helper's context, leaving the lead agent's context free of them. Claude Managed Agents supports this arrangement through its beta multiagent feature: the lead is created with a `multiagent` config whose `type` is `"coordinator"`, and the helper is a subagent listed in that config's `agents` roster.